`Layout version` is a line in the saved floor layout used by the floor view, the plant schematic in Claude for Manufacturing's daily-production-report skill. It increases by 1 when the floor changes. The floor view does not re-read a changed drawing automatically. A changed floor instead calls for a new setup turn, the attended step in which Claude reads the drawing and proposes a layout, and that layout must be confirmed again.